**Before I design around schema-constrained JSON from Claude, what won't it work with?**

JSON outputs (`output_config.format`) have two incompatible features.

The first is citations. Citation blocks have to be interleaved with text, and that conflicts with strict JSON schema constraints, so the Claude API answers with a 400 error if you enable citations alongside `output_config.format`.

The second is message prefilling. You can't prefill Claude's response in a request that uses JSON outputs.

Web search is a case to watch. A JSON outputs request that uses web search goes through without an error, but the JSON you get back carries no citations.